A lawyer who mostly handles real estate is reviewing a deal for a friend. The seller of some Anthropic stock boasts that his team designed the paperwork so that the company's rules "don't apply." When she asks for proof that the company signed off, he changes the subject.

Both behaviors are ones that Anthropic warns about. People should be especially cautious of someone who claims to have structured a transaction to avoid company restrictions, and of someone who cannot provide documentation of board approval for the transfer. Approval matters because Anthropic's bylaws make any sale or transfer of its stock, or of an interest in it, void without the approval of its Board of Directors. The lawyer's request for that documentation is the right test, and the seller's boast should increase her friend's caution.